Benedikt maintains internal tooling and changed his organization's Claude Code plugin lists in the claude.ai console. At startup on test machines, the built-in guard hasn't moved as he configured, and one company plugin is treated as the developer's own.

Both effects come from how Claude Code handles cached server-managed settings (Team and Enterprise plans). Until the session's fetch confirms the payload, a cached `prependPlugins`, `appendPlugins` or `enabledPlugins` value can't remove the built-in guard, change its position or turn it off.

The second effect occurs only on a machine where an endpoint-managed source, meaning MDM or a managed settings file, lists or enables plugins of its own. There, a plugin that only a cached list enables counts as the user's, not the organization's, until the fetch confirms the payload. Benedikt should check plugin behavior after the background fetch succeeds.